**Q: Planning a weekend trip with friends who want to see what they're signing up for. If I ask Claude for komoot routes, I get more than a wall of text, right? How would I tell how hard a route is?**

Right, there is a visual option. Results from the komoot connector for Claude can be shown as an interactive widget, in the form of either a map or a carousel. The widget carries route details and photos, along with distance, elevation, duration and difficulty. Those four measures are the ones to check when judging how demanding an outing will be, and the photos give your friends a look at it. The results also include links to komoot, so you can follow a route through to komoot itself.